`kind: "task-notification"` in the TypeScript Agent SDK's `SDKMessageOrigin` marks a synthetic turn injected for a delivery that arrives without a fresh user prompt, such as a finished background task. A prompt that the application declares as a scheduled run carries this kind too.

```typescript
{
  kind: "task-notification";
  subkind?: "scheduled-trigger" | "peer-send-message" | "external-event";
  fireReason?: string;
  runId?: string;
}
```

The optional `subkind` marks what raised the notification and requires Claude Code v2.1.213 or later. The value `peer-send-message` needs v2.1.224 or later, and `external-event` needs v2.1.330 or later.